**Minimal Python loop for tool use with the Claude API?**

*Experienced dev here. Just show me the skeleton.*

```python
def run_conversation(messages):
    while True:
        response = chat(messages, tools=[get_current_datetime_schema])
        add_assistant_message(messages, response)
        print(text_from_message(response))

        if response.stop_reason != "tool_use":
            break

        tool_results = run_tools(response)
        add_user_message(messages, tool_results)

    return messages
```

The functions `chat`, `add_assistant_message`, `text_from_message`, `run_tools` and `add_user_message` are helpers that you write yourself, and `get_current_datetime_schema` describes the one tool offered to Claude in this example. Each pass calls Claude, records the reply, prints its text and checks `stop_reason`. A value of `"tool_use"` means Claude requested a tool, so the loop runs the tools and appends their results. Any other value ends the loop, and the function returns the message list.